**Q: OG Ads Manager only touches ad accounts, right? No analytics or tagging tools?**

That's not correct. The OG Ads Manager plugin in the Claude marketplace goes beyond ad platforms. Its listing names four more tools that you can report on and manage from Claude: GA4 (Google Analytics 4), Search Console, Tag Manager and Merchant Center. These sit next to the ad networks it supports, such as Google Ads, Meta Ads and TikTok Ads. GA4 and Google Search Console also have their own included component, called analytics-search, which covers things like traffic by channel and organic queries.